**Q: I came across `BetaBillTo` in the Claude platform's beta Messages API. I assume I put the ID of the paying organization in there?**

No, `BetaBillTo` doesn't hold an organization ID. It states who is billed for a request, and it takes one of exactly two string values:

- `"self"`
- `"user_profile"`

A separate type with a similar name is the one described in terms of organizations: `BetaBillingPolicy` is an object that declares which organization is billed for the request. To keep them apart, remember that `BetaBillTo` is a choice between `"self"` and `"user_profile"`, while `BetaBillingPolicy` is an object.